Complexity limits are one part of the schema rules for Claude's structured outputs, the feature that makes a response from Claude follow a developer's JSON schema. They restrict how complex that schema, sent in `output_config.format` on a Claude API request, is allowed to be. The limits stand beside three other parts of the rules: supported JSON Schema features, property order and schema compilation. They apply to a schema of any origin, including one sent as raw JSON. Structured outputs is a stable feature, available on supported models such as `claude-fable-5-2`, `claude-opus-5-6` and `claude-haiku-4-5-20251001`.